Mariana Sesay runs Claude Code from a nightly script that summarizes her team's open tickets. The script has no person at the keyboard, and she wants to cap how long it sits at the start while its external tool servers connect.

Claude Code 2.1.274 added the environment variable `CLAUDE_CODE_MCP_STARTUP_WAIT_MS` for this case. It bounds how long the first non-interactive turn waits for MCP servers (the external servers that give Claude extra tools) that are still connecting. Setting it to `0` means don't wait at all.

Mariana's summary job doesn't depend on those servers for its first step, so she puts this in the script's environment before Claude Code starts:

```bash
export CLAUDE_CODE_MCP_STARTUP_WAIT_MS=0
```

The variable applies to the first turn of non-interactive runs, which is the turn her script was stalling on.